If Claude Science code in a chat can reach package sites but not another site from the virtual machine on your computer, choosing **Any website** or **All domains** won't fix it. Within a chat, those two options cover package sites only. The fix is to list each needed site in **Settings > Capabilities** (an Owner uses **Organization settings > Capabilities** on Team and Enterprise plans) and begin a new chat. A Cowork task behaves differently: there, both options also open sites beyond package sites.